**I assumed a pause freezes everything, so I planned to leave the agent paused and look through its old archived sessions next week. Safe?**

No. Pausing an agent on a self-hosted Claude Managed Agents server interrupts its running sessions and refuses new work, but it gives no protection to the `/workspace` volumes of sessions that are terminated, archived, or deleted. Those sessions can lose their volumes at any time, whether or not the agent is paused. The `/workspace` volume is the storage that holds a session's working files, so if you want them for your investigation, copy them now. One way is to mount the volume read-only and copy from it with a tool that doesn't follow symbolic links, such as `tar`.